**Surely Haiku 5.5 doesn't think unless I ask it to?**

*I've always treated extended thinking as something you opt into with a token budget. I picked Claude Haiku 5.5, sent no thinking settings at all, and planned to add a budget later for harder prompts.*

Both parts of that plan need revising. On Claude Haiku 5.5, thinking is on by default, so your requests with no `thinking` field already use it. The mode is adaptive thinking, written `thinking: { type: "adaptive" }` in a Claude API request, and it is the only thinking mode Haiku 5.5 has.

The budget you meant to add later will fail. A `budget_tokens` value sent to Claude Haiku 5.5 is rejected with a 400, because the fixed-budget form belongs to older Claude models.